# Help desk reply: "I can't find where to switch on HIPAA for our Claude API organization"

Hi Tomás,

You're looking for HIPAA readiness, the arrangement that lets an organization with a signed Business Associate Agreement (BAA) process protected health information (PHI) through eligible Claude API features. Here is what I'd check, in order.

**Your role.** The **HIPAA compliance** card is shown to organization admins with the HIPAA management permission. If our organization is eligible but you can't open the page or find the option, an organization admin should do the enablement. Tell them up front that it is permanent.

**The page.** The card is on the Claude Console's Data privacy page, `platform.claude.com/data-controls/privacy`. That address may open a different page, and in that case the card is on the page you landed on. Should you see a dropdown menu at the top and no card, pick **Organization**.

**The route.** The Console flow is for eligible organizations that can use Anthropic's standard BAA. If legal requires negotiated terms, we go through our Anthropic account team. An organization with a zero data retention (ZDR) arrangement can't use the self-serve configuration, and Anthropic's HIPAA Implementation Guide explains how the BAA applies in that case. Neither route works if Anthropic holds a record that the organization doesn't process PHI.

**Who the admin contacts.**

- The card is there but **Enable** is disabled: Anthropic support (`https://support.claude.com`) or the account team.
- The card is hidden because the company confirmed no PHI processing: PHI work goes in a separate organization.
- The card is missing for some other reason: the Anthropic sales team (`https://claude.com/contact-sales`). Anthropic then executes the BAA and enables HIPAA readiness.

Regards,
Platform team